**For a tool that only searches an API, I'd mark it read-only and idempotent, not destructive, and open-world. Does that match what Anthropic's mcp-builder example does?**

It matches. The Node/TypeScript guide in the mcp-builder skill of Anthropic's anthropics/skills repository, covering v1 of `@modelcontextprotocol/sdk`, sets four MCP tool annotations on its sample `example_search_users` tool. They sit in the `annotations` field of the config object passed to `registerTool`:

```typescript
annotations: {
  readOnlyHint: true,
  destructiveHint: false,
  idempotentHint: true,
  openWorldHint: true
}
```

Three of the four hints are `true`, and only `destructiveHint` is `false`. The sample tool searches existing users through an API request and does not create or modify them.